While reviewing a colleague's prototype, a test engineer at a furniture retailer noticed that it kept taking pictures of the screen as Claude filled in an order form. He asked what the pictures were for and whether they had anything to do with the task.

They do. The prototype uses computer use, a beta feature that lets developers direct Claude to operate a computer by interpreting screen content, moving a cursor, clicking and inputting text. When a user prompts it, the feature collects screenshots from the computer's display, and Claude uses those images to interpret the interface and interact with it. In the order form, the screenshots are how Claude makes sense of the fields and buttons it works with.

Computer use is currently available only to commercial customers on the Anthropic API, built and enabled by a developer.